A data team's dashboard shows what an agent says while it migrates customer tables. The panel stays blank for long stretches, though the agent is clearly busy. The developer has been checking the event handler for a bug and finds none.

The gap comes from how a Claude Managed Agents session with async tools works (beta, header `managed-agents-2026-04-01`). The agent's text reaches the client as `agent.message` events. Text that the agent writes in the same response as starting a script or a wait might have no such event, so it might never reach the dashboard. To make a report more likely while scripts are open, the client sends a `user.message` event that asks for one, such as "Tell me how far the migration has gotten." The request raises the chance of a report without guaranteeing it.